Priya, a network engineer, opened the firewall for the one hostname her agency received during onboarding, yet staff cannot finish signing in to Claude Desktop. The cause is that Claude for Government involves two programs with different needs.

The desktop application itself reaches the Claude for Government service hostname, provided during onboarding, for configuration and model inference. Sign-in does not take place inside the app. It happens in the user's default browser, and that browser must be able to reach three destinations: the same service hostname, the Claude for Government sign-in service, and the agency's identity provider.

The sign-in service is a separate host, which the agency's Anthropic representative provides. Priya asks the representative for it, then confirms that the default browser on staff devices can reach all three destinations.